# Worked example: narrowing a key list by Workspace and by status

A developer wants to see the API keys for one Workspace and, separately, every key that has expired. Both jobs use the Claude API's List API Keys endpoint, `GET /v1/organizations/api_keys`, which returns the organization's API keys a page at a time.

She first confirms that the plain request works:

```bash
curl https://api.anthropic.com/v1/organizations/api_keys \
    -H 'anthropic-version: 2026-10-21' \
    -H "Authorization: Bearer $ANTHROPIC_API_KEY"
```

The credential travels as a bearer token in the `Authorization` header. She keeps `anthropic-version` in place, although this endpoint lists that header as an optional string.

For the first job she adds `workspace_id`, an optional string query parameter that filters by Workspace ID:

```bash
curl "https://api.anthropic.com/v1/organizations/api_keys?workspace_id=wrkspc_01AbCdEfGhJkLmNpQrStUvWx" \
    -H 'anthropic-version: 2026-10-21' \
    -H "Authorization: Bearer $ANTHROPIC_API_KEY"
```

A Workspace ID also appears inside the key object of Anthropic's example response. That key has `key_type` `"user"`, and its `scope` is `{"type": "workspace", "workspace_id": "wrkspc_01AbCdEfGhJkLmNpQrStUvWx"}`. Its `principal` is `{"type": "user_actor", "user_id": "user_01WxYzAbCdEfGhJkMnPqRsTu"}`.

For the second job she uses `status`, the optional filter for API key status. Four values are accepted: `"active"`, `"archived"`, `"expired"` and `"inactive"`. Expired, inactive and archived are three separate values, so she chooses the one that matches her question:

```bash
curl "https://api.anthropic.com/v1/organizations/api_keys?status=expired" \
    -H 'anthropic-version: 2026-10-21' \
    -H "Authorization: Bearer $ANTHROPIC_API_KEY"
```